**Q: One-liner to scaffold the directories for a new Claude Code plugin skill?**

The skill-development skill in the plugin-dev plugin (anthropics/claude-plugins-official) gives this command for the "Create structure" step of its workflow:

```bash
mkdir -p skills/skill-name/{references,examples,scripts}
```

Here `skill-name` is a placeholder, so replace it with the name of the skill being built. The command makes a folder for the skill under `skills/` with three subdirectories: `references/` for detailed documentation, `examples/` for working code and `scripts/` for utilities. It creates directories only. Writing SKILL.md is the next step in the workflow, and the three subdirectories are filled as needed in the step after that.